Disabling spoken conversations with Claude across a Team or Enterprise organization is a task for an Owner or Primary Owner. The change reaches two features: voice mode itself and Claude Code's voice calls both go off together. Two others are left alone, namely read aloud and dictation (speech-to-text entry of prompts). The setting is found under Organization settings > Capabilities.